A developer testing a new agent sends one more Claude API request and gets no model output back. The Console organization has nothing left to spend: the credits included with the Claude Max, Ultra, or Team plan are used up, and there are no purchased credits to fall back on. Requests made against an exhausted credit balance come back with the following text:

```text
Your credit balance is too low to access the Anthropic API. Please go to Plans & Billing to upgrade or purchase credits.
```